**The user says "stop the second import"**

Two imports are running as async tool calls on the Claude Messages API, and the application offers a cancel tool that takes an identifier. For `claude-opus-5-6` to call that tool, it needs the identifier of the second import. The place to supply it is the import's running result, the `tool_result` with `status: "running"`, as a job ID in the `content`. Writing the same job ID into every late result can also help Claude match parallel outputs to the right calls.